One helper out of fifty seems to be going in circles while a fitness app's agent rewrites exercise descriptions. The developer wants to kill just that helper or, failing that, send a signal that ends the whole job.

Neither exists for a workflow run in Claude Managed Agents (dynamic workflows, beta), where an agent-written program runs many agents in session threads. A client can't stop one of a run's threads by its ID, or archive one while its run is open. No event a client sends ends a run; `user.interrupt` stops the agent's turn and ends no run.

The route that works is a `user.message` asking the agent to stop its runs. A stopped run ends with this `result`:

```json
{"type": "stopped"}
```

Archiving the session can also end open runs, though that request might return 400 while a run is open.